# Worked Example: Preparing a Project Update with Claude and Microsoft 365

Priya manages a product launch and has connected her work account through Claude's Microsoft 365 connector. Her admin hasn't enabled write tools, the optional tools that let Claude take actions such as sending email. She asks: "Where does the launch stand, and what was decided this month?"

**Documents.** Claude searches the SharePoint sites and shared drives that Priya has permission to access, which covers team sites, communication sites, document libraries, and shared OneDrive folders. It analyzes a planning file in her OneDrive without her uploading it, consolidates information from the different locations, and analyzes trends across the documents.

**Email.** Claude searches Outlook threads and reads message content and metadata, filtering by date, sender, and subject to isolate this month's client feedback.

**Calendar.** For a meeting that Priya missed, Claude reviews the meeting summary, attendee information, and content in Outlook Calendar.

**Teams.** Claude looks for decisions in chat messages and channel discussions where Priya is a participant.

Priya then makes two follow-up requests. First, she wants her project pointed at the launch team's SharePoint site alone. The connector can't be scoped to an allowlist of sites, because Sites.Selected is not supported; it searches across all SharePoint content she already has permission to access.

Second, she asks Claude to email the update to her director. With write tools off, the integration is read-only, so Claude can't send it. Had her admin enabled them, any action would still stay within her existing Microsoft 365 permissions, and Claude couldn't change Teams settings or permissions in either case.